**Listing departments, entities, geos, users and vendors from Claude**

Departments, entities, geos, users and vendors each have a listing tool in one Claude marketplace plugin for legal teams' matter, vendor and spend data. In that order, the tools are `list_departments`, `list_entities`, `list_geos`, `list_users` and `list_vendors`. Alongside these five sits a further tool called `resolve_filter_name`. All six are provided by the Brightflag plugin, which links Claude with the Brightflag Enterprise Legal Management platform.